**Ten minutes of life, 60 seconds of tolerance**

Ten minutes after issue, the identity token that Claude presents to your authorization server in a Claude Tag connection has expired. Your server's clock may differ slightly from the issuer's, so configure the verifier to tolerate clock skew of no more than 60 seconds. The claim to verify for this purpose is `exp`.